**Why a `claude -p` run can pause before its first turn**

A delay of up to 30 seconds at the start of a non-interactive run can come from MCP servers that are still pending. Claude Code v2.1.221 and later holds the first turn for them when `--mcp-config` is passed with `-p`. Remote servers with a cached tool list are not waited for, and the `system/init` event lists them as `pending`. In a self-hosted environment, a shorter wait replaces the usual one. The 30 seconds is the default of the startup timeout named `MCP_TIMEOUT`.